A librarian building a search tool for her town's local history archive has turned each document and each search phrase into a list of numbers, and she now needs a way to decide which lists are closest together. She worries that picking the wrong formula will ruin the results.

Those lists are text embeddings: vectors of floating point numbers that represent text strings, where a smaller distance between two vectors predicts that the texts are more related. The embeddings guide in Anthropic's Claude Cookbooks (`third_party/VoyageAI/how_to_create_embeddings.md`) addresses her question in its FAQ. It says that cosine similarity is a popular choice for calculating the distance between two embedding vectors, "but most distance functions will do fine." On that advice she can start with cosine similarity, the common option, knowing that the guide does not treat it as the only workable measure.